**Oops, I commented `@claude approvals rerun` on a fork's pull request and forgot the commit SHA. Which commit did I just vouch for, if any?**

Without a SHA, the command can cover whichever commit was the latest at the moment you commented. In Claude Approvals, vouching is how a maintainer (someone with write access) lets classifiers such as Code Review run and count for a commit on a fork's pull request, outside observe mode.

If the contributor pushed after you read the change but before you posted, the latest commit might not be the one you read. The standard form names the commit explicitly: read the change, then comment `@claude approvals rerun` followed by the latest commit's full SHA, with that as the comment's only text.